**Q: I know MCP input schemas have to be objects at the top level, so I assume output schemas do too. My tool returns a list of users. Do I need a wrapper object?**

No wrapper is needed. In the Model Context Protocol (MCP) 2026-07-28 schema, a `Tool`'s optional `outputSchema` describes the output returned in the `structuredContent` field of a `CallToolResult`, and it can be any valid JSON Schema 2020-12. The object-root rule applies to `inputSchema` only. A `list_users` tool can declare an array directly:

```json
"outputSchema": {
  "type": "array",
  "items": {
    "type": "object",
    "properties": {
      "id": { "type": "string" },
      "name": { "type": "string" },
      "email": { "type": "string" }
    },
    "required": ["id", "name", "email"]
  }
}
```